**What are my options for controlling internet access from a cloud environment in the Claude API?**

There are two network policies, chosen through `config.networking` on a `cloud` environment in the beta Create Environment call (`POST /v1/environments`).

`{"type": "unrestricted"}` gives the environment unrestricted network access and has no further fields.

`{"type": "limited"}` narrows access, and three fields control it: `allowed_hosts` lists the domains the container can reach, `allow_mcp_servers` permits outbound access to MCP server endpoints configured on the agent, and `allow_package_managers` permits outbound access to public package registries.

```json
{
  "type": "cloud",
  "networking": {
    "type": "limited",
    "allowed_hosts": ["api.example.com"],
    "allow_mcp_servers": false,
    "allow_package_managers": false
  }
}
```